**Why skills are absent by default in the Daytona demo**

Sessions in the Daytona demo of anthropics/claude-quickstarts run without downloaded skills under the default configuration. This follows from where credentials live: the Daytona sandbox holds only a per-session secret, while the skills API accepts nothing but the self-hosted environment's key, which remains on the host. The missing download does not stop the runner, `sandbox_runner.py`, which continues after writing the log line `failed to download skill`.